**HTTP-layer versus object-layer captures**

An HTTP-layer capture is a recording of Claude API requests taken where they are sent, and it is the right input for diagnosing preserved-thinking prefix mismatches. The prefix check tests whether the conversation before a replayed `thinking` block is unchanged, and it catches changes introduced when an application re-serializes its history. A capture reconstructed from ORM rows or domain objects hides that re-serialization, so the edit responsible for the mismatch does not show up in it.